**Blocked Claude API calls in cloud sessions**

Blocked Claude API calls are requests from your code that fail in Anthropic-hosted Claude Code cloud sessions because they carry another organization's credential. The blocking starts the week of December 14, 2026, affects some calls, and applies to sessions whose environment has **None** or **Limited** network access. Your own Claude Console API keys are affected as well. Sessions run in your claude.ai organization, so a Console key counts as another organization's credential.